The Pega Blueprint connector lets Claude produce a full application design in one step. The user describes what they want, and Claude calls the Blueprint tool. The design that comes back covers five things: case lifecycle stages, the steps within each stage, supporting data objects, channels, and personas. Pega Blueprint, the product behind the connector, is an AI-powered application design tool.